**Error handling for plugin marketplace updates**

*Does this endpoint have its own error codes, and where in the body would I read them?*

The Update Plugin Marketplace endpoint of the Plugins API (`POST /v1/organizations/plugin_marketplaces/{marketplace_id}`) can return the code `sandbox_egress_restricted`, which arrives with HTTP status 403. You read it from `error.details.error_code` in the response body. Check that field as well as the status, since a 403 is also what you get for trying to update a member's personal marketplace. Beyond this code, the endpoint can return the Claude API's general HTTP errors, so your handler should cover those too. The Plugins API is offered to Claude Enterprise organizations only, and not where HIPAA readiness is enabled.